Moving a Go program from plain Claude streaming to streaming with tools changes how text is read. In the plain style of the Claude API Go SDK, started with `client.Messages.NewStreaming`, the loop type-switches on each event and on its delta until it matches `anthropic.TextDelta`. The beta tool-runner style drops the type switch and prints one field on every event, since events other than text deltas leave that field empty.

```go
for event, err := range events {
    if err != nil { log.Fatal(err) }
    fmt.Print(event.Delta.Text)
}
```

That field is `event.Delta.Text`, and `events` comes from ranging over `runner.AllStreaming(ctx)`.